With ``unexpected `tool_use_id` found in `tool_result` blocks`` (a 400 error in the Claude Messages API) and no `tool_use` block in `messages` whose `id` matches, three explanations are possible:

- The `tool_use_id` is wrong. Correct it.
- A message thread contains the call. In the continue request's first message, put the late result (one that follows an earlier result of the same call) before any text.
- The messages that contained the call are gone. Restore the call and its results from your own copy, or drop every result of that call.